**The `request_uri` and missing callbacks in linked billing**

In linked billing, part of the Claude Platform OAuth beta, the `request_uri` is the value from a pushed authorization request that is used to send a customer to the approval page. It expires 10 minutes after you create it and works only once. With an expired or reused `request_uri`, the approval page shows an error and never redirects the browser to your app. A person who closes the approval page also produces no callback. Your app can't distinguish these three cases, so it handles them identically: create a new pushed authorization request and send the person to approve again.